A TypeScript backend for a conference site turns speaker bios into typed profile objects using `client.messages.parse()`. On Claude Sonnet 5.6 the server sometimes crashes with an unhandled exception, and right after a new schema ships it sometimes gets an error status back.

Two separate failures are possible with structured outputs on Claude Sonnet 5.6. In the TypeScript and Python SDKs, `client.messages.parse()` can raise a JSON error, so the call belongs inside error handling that catches it. Separately, the Claude API can respond with a 429 or 529 error when it compiles a JSON output schema. Those two statuses should be retried. The backend should also be on the latest version of its SDK, and use a JSON output only when the stop reason is `end_turn`.